A backend developer with ten years of experience wonders what his day would look like if software agents handled long, complicated jobs without him typing every line. The page for the on-demand webinar "Mastering Async Agents: Production Insights from Cognition Labs" points to one company's answer. According to that page, Cognition, the maker of the AI Software Engineer Devin, uses Claude to deploy agents that work independently on complex tasks. The page says this enables new workflows in which developers become supervisors rather than hands-on coders. To hear how Cognition does it, he can watch the webinar, a joint session from Cognition and Anthropic featuring Cognition co-founder Walden Yan and Jeremy Hadfield of Applied AI at Anthropic.